**Briefing: annotation and privacy masking in the Zoom Cobrowse SDK**

*Subject.* The Zoom Cobrowse SDK shares a customer's web page with a support agent. Two of its features shape what appears on that shared screen: annotation adds marks, and privacy masking hides content from the agent. The details below come from the zoom-cobrowse-sdk skill in the partner-built Zoom plugin, in the GitHub repository anthropics/knowledge-work-plugins.

*Who can draw.* Both parties can. The agent's drawing is enabled by `allowAgentAnnotation: true`, and the customer's by `allowCustomerAnnotation: true`.

*What they draw with.* Two pens are offered. The ordinary pen is persistent, while the vanishing pen disappears after 4 seconds. The remaining tools are a rectangle, a color picker, an eraser and undo/redo.

*How fields are hidden.* The `piiMask` setting keeps sensitive fields from agents. Its `maskType: "custom_input"` value masks specific fields, `maskCssSelectors` takes CSS selectors, and `maskHTMLAttributes` takes HTML attributes.

```javascript
const settings = {
  piiMask: {
    maskType: "custom_input",
    maskCssSelectors: ".pii-mask, #ssn",
    maskHTMLAttributes: "data-sensitive=true"
  }
};
```

In the skill's sample customer page, an input is marked for masking with the class that the selector names:

```html
<label>SSN: <input type="text" class="pii-mask" placeholder="XXX-XX-XXXX"></label>
```

*Limits of masking.* Support depends on the kind of content.

| Content | Masking |
|---|---|
| Text nodes | Supported |
| Form inputs | Supported |
| Select elements | Supported |
| Images | Not supported |
| Links | Not supported |